**`user.id` outside Claude apps gateway sessions**

`user.id` is a standard attribute in Claude Code's OpenTelemetry export. Outside Claude apps gateway sessions, it is a random anonymous identifier that Claude Code generates on first run and persists in `~/.claude.json`. The value contains no personal information and is not derived from the user's Claude account. No setting controls the attribute. Deleting `~/.claude.json` causes Claude Code to produce a new, unrelated value on the next run.